**Making a command vanish from every client**

Marcus works with Claude Code in his terminal, from his phone and through an internal tool his team built. An outdated `deploy` routine should disappear from all three, and he expects to have to hide it three times.

Setting the skill to `"off"` in the `skillOverrides` setting covers them together:

```json
{
  "skillOverrides": {
    "deploy": "off"
  }
}
```

Besides removing the skill from the terminal `/` menu, `"off"` hides it from the command lists advertised to Remote Control clients, such as his phone, and to Agent SDK callers, such as the internal tool. If Marcus invokes the hidden skill by its full name out of habit, Claude Code returns the `skillOverrides` error and doesn't run it. The setting has no effect on skills from marketplace-installed plugins.